**Q: So I completely missed Code w/ Claude 2026 Tokyo, which I'm a bit sad about. I figured it was one of those events where nothing gets recorded and you had to be in the room. Am I out of luck?**

You aren't, because recordings exist. Keynotes, demos and conversations with the teams behind Claude were recorded at Code w/ Claude 2026 Tokyo, and they are available to replay. The event's listing on claude.com describes them in these words: "Keynotes, demos, and conversations with the teams behind Claude. Recorded at Code w/ Claude 2026 Tokyo and ready to replay."